An operator tightens a support bot's rules while a long conversation with Claude Fable 5.2 is in progress. Rewriting the top-level `system` prompt would break preserved thinking, the Claude API check that matches each thinking block to the prompt, tools and messages before it. Appending the new rule at the tail is just as strong as a re-rendered prompt, and subsequent thinking blocks are checked against a record that includes it. The vehicle is an appended `role: "system"` message. Its plain form is beta-free on Claude Fable 5.2, whereas `clear_at` and the tool-change blocks each need a beta.